Cowork in the cloud lets a user start a Claude Cowork task on the web, in Claude Desktop, or in Claude Mobile, and Claude keeps working even when the computer is off. Each task is its own session. Tasks that use files, apps, or a browser on the user's computer need Claude Desktop open. Organizations with the HIPAA configuration applied can't use Cowork in the cloud. It is a place to work after the retirement of Dispatch, but it doesn't match Dispatch feature for feature.